An IT manager, Rahul, wants a monthly list of which colleagues account for Claude spend, with names and email addresses. His first draft treated the person on each row as a bare ID and planned a separate lookup.

With the Claude API's beta Get Cost By Dimension endpoint (`GET /v1/organizations/analytics/cost`), `group_by[]=actor` breaks cost out per identity. In the example response, `group.actor` for a user is an object:

```json
{
  "deleted": false,
  "email_address": "user@example.com",
  "name": "Jane Doe",
  "type": "user_actor",
  "user_id": "user_01WxYzAbCdEfGhJkMnPqRsTu"
}
```

Its five fields are `deleted`, `email_address`, `name`, `type` and `user_id`, a `user_...` tagged ID that the `actor_ids[]` filter accepts. Rahul checks that `type` is `"user_actor"` before reading these fields, because usage can also be attributed to `api_actor`, `federated_actor` or `service_account_actor` identities. The request needs an API key with the `read:analytics` scope or an Admin API key.